The `ant` CLI reaches the Claude Messages API through `ant messages create`, which accepts a request in two forms. The flag form uses `--model`, `--max-tokens` and a separate `--message` for every message:

```bash
ant messages create \
  --model claude-haiku-5-5 \
  --max-tokens 1024 \
  --message '{role: user, content: "Name three rivers."}'
```

The other form passes a YAML body through a heredoc that opens with `<<'YAML'`. Its keys are `model`, `max_tokens` and `messages`, with an underscore in `max_tokens` where the flag has a hyphen.